The hours ladder in the `quote-build` skill of Anthropic's Claude for Manufacturing plugin fixes what each operation carries on the internal sheet, the estimator's working document. An operation shows its rung (the rank of the source its hours came from), its path, its cutting-data basis, its setup and run hours as separate figures, a range, and its variance against every other source that exists. All of this stays internal. The customer quote carries prices, and none of the hours detail reaches the customer.